**Where does the `applicationToken` for an Enterprise Frontier Safeguards platform application come from? Does Anthropic email it?**

It comes back in the response to an AWS CLI call. Applying as an Enterprise Frontier Safeguards (EFS) platform on Amazon Bedrock opens with two commands, run in this order:

```bash
aws iam enable-outbound-web-identity-federation

aws bedrock start-trusted-access-program-account-application \
  --program-identifier anthropic-efs-platform \
  --region us-east-1
```

The first turns on outbound identity federation, which lets AWS confirm to Anthropic that the account is yours. The second starts the application, and its response holds the `applicationToken`. That token goes into the Verification Portal link, which you open within an hour and treat as a secret.